Greta administers a shared Linux build server. A developer reports that one Claude Code session never gets notes from his other terminals, and Greta wants to see whether that session has an address to deliver to at all.

In a Claude Code session with cross-session messaging, `/status` shows a `Peer address` row. It holds the session's own inbox address, the place where other sessions on the machine deliver messages. When Claude Code couldn't set up an inbox, the row shows `unavailable` and the reason.

Greta has the developer run `/status` in the affected session and read that row. If it says `unavailable`, the stated reason tells her where to look. An address alone doesn't prove messages are accepted, because a session that refuses them shows no visible change in `/status`.